Prompt engineering, as Claude Academy teaches it in the course Claude with Google Cloud's Vertex AI, is the work of taking a prompt you have already written and improving it so that the outputs become more reliable and higher in quality. The process is iterative. You begin with a basic prompt, evaluate how well it performs, and then systematically apply engineering techniques to make it better.